A prompt writer is drafting instructions for an agent in the Agent Battle workshop (anthropics/cwc-workshops). He needs to know what the Minecraft bot can report about itself: whether it is hungry, what it holds, and whether its last command failed.

The bot's `GET /state` endpoint answers with one JSON snapshot. Its top-level fields are `connected`, `position`, `health`, `food`, `time_of_day`, `dimension`, `inventory`, `equipped`, `nearby_blocks`, `nearby_entities`, `busy` and `last_error`. The `equipped` field covers the hand and the armor slots. The shape is:

```jsonc
{
  "connected": true,
  "position": {"x","y","z"},
  "health": 20, "food": 20,
  "time_of_day": 6000,
  "dimension": "minecraft:overworld",
  "inventory": [{"name","count","slot"}],
  "equipped":  {"hand", "armor": {"head","torso","legs","feet"}},
  "nearby_blocks":   [{"name","pos","distance"}],
  "nearby_entities": [{"name","type","pos","distance"}],
  "busy": false,
  "last_error": null
}
```

Hunger is in `food`, the held item in `equipped`, and errors in `last_error`.